**Three fields to set before you know how the action went**

Part of the reply to a computer use call can be built before the action runs, because it never varies with the outcome. For `computer_toolset_20260801` on the Claude API, Python code can create these keys first and add `content`, plus `is_error` for a failed or skipped action, afterward:

```python
result = {
    "type": "tool_result",
    "tool_use_id": block.id,
    "toolset_name": "computer",
}
```

Here `block` is the `tool_use` block from Claude's response. Building the dictionary this way keeps every branch from omitting the key that names the toolset, `"toolset_name": "computer"`.